Researchers at a biotech startup complain that Claude in Slack never finds the discussion where a reagent supplier was chosen, even though it happened in a public channel anyone can open. Weeks earlier, during setup, the founder had narrowed Claude's search reach.

The cause is Claude Tag's **Channels Claude can search** setting. Under **Only channels Claude is in**, workspace search can't find messages in public channels Claude hasn't been added to, so answers can miss context the team expects Claude to have. Most organizations can leave the setting on its default, **All public channels**.

As an Owner of the Claude organization, the founder can switch it back in the **Channels** group on the **Advanced** tab of the page where she changed it, under **Claude's access > Channels**. Inviting Claude to that one public channel also brings it into search.